**Can I tell Claude to be more economical by setting a small `max_tokens`?**

No. On the Claude API, `max_tokens` is a ceiling on output that the model never sees, so Claude cannot plan a shorter answer around it. When generation reaches the limit, the response is cut off mid-thought and comes back with `stop_reason: "max_tokens"`.

Think of the parameter as a backstop, and do your cost tuning elsewhere. If the visible answer is too long, describe the exact output shape you want in the prompt. If the reasoning is too long, adjust the effort parameter, which scales thinking and tool-call depth on models that expose it.